**How to Schedule Launch Communications for Claude Cowork**

Stage your messages so that users know what is coming, why it matters and where to get help. One theme belongs in all of them. Claude Cowork works with a person's files, tools and browser and hands back finished work, which is a different experience from asking Claude questions. Each message should restate this delegation model: describe a task, supply context and tools, define what good looks like, and come back to a deliverable.

**Two weeks before launch**
- Have leadership explain what Claude Cowork is, why the organization is adopting it and what to expect, stressing that it is for delegating real work and not just chat.
- Share the training schedule and self-service resources.
- Tell users who their department champion is. Champions are enthusiastic adopters who help their peers.

**Launch day**
- Send the onboarding guide with install instructions, or confirm that the app has already been pushed through your MDM (device management) tool.
- Announce the support channel and the office hours schedule.
- Place champions in their departments for first-time setup and questions.

**First week after launch**
- Circulate early tips and quick wins. Name specific tasks that were delegated, and emphasize the deliverable received, not merely that someone used Cowork.
- Surface success stories from champions or pilot users.
- Remind everyone about training resources and the support channel.

**Ongoing**
- Share regular tips and feature spotlights, such as new plugins, scheduled task patterns and Chrome workflows.
- Give leadership a monthly usage update built on the success metrics you defined.
- Hold quarterly reviews to assess adoption and recalibrate targets.